`claude-fable-5-2` and `claude-mythos-5-2` are the model IDs of Claude Fable 5.2 and Claude Mythos 5.2, which Anthropic released on November 9, 2026. Anthropic built them for demanding reasoning and long-horizon agentic work. At launch they shared one price: $8 USD per MTok (million tokens) of input and $40 USD per MTok of output. Access was where they differed, because Claude Mythos 5.2 was offered only to organizations verified through Anthropic's verification programs, of which the Cyber Verification Program is one example.